# How to connect Claude Desktop on 3P to Claude Models on Google Cloud (Anthropic managed) with gcloud sign-in

Claude Models on Google Cloud (Anthropic managed) is the Claude API, operated by Anthropic and billed through Google Cloud. The gcloud sign-in method suits users who have the gcloud CLI and their own Google accounts. Each device needs Claude Desktop 19.9903.0 or later, and each user needs the `roles/claude.user` role on the Google Cloud project.

1. Install the gcloud CLI on each device. The authentication method has to be in place on a device before you configure the app there.
2. Have the user run this command in a terminal and sign in when the browser opens:

   ```bash
   gcloud auth application-default login
   ```

   The command stores the user's Application Default Credentials on the device. When the sign-in expires, the user repeats it.
3. In Claude Desktop, open **Developer > Configure Third-Party Inference…**.
4. In the **Connection** section, set **Inference provider** to **Claude Models on Google Cloud (Anthropic managed)**, then fill in **Google Cloud project ID** and **Claude workspace ID**.
5. Set **Credential kind** to **Cloud vendor profile** and type nothing in **GCP credentials file path**. With no path configured, Claude Desktop uses the Application Default Credentials from step 2.
6. Under **Models**, add at least one full model ID. The **Cloud vendor profile** kind requires this list, and the IDs match those on the Claude API, such as `claude-sonnet-5-5`.
7. Click **Test connection**. Once the test passes, click **Apply Changes** and then **Save & Restart**.